**Production checklist for exporting Claude SDK spans**

Three practices apply when Claude SDK spans (a beta feature) leave a production service. Vendor credentials should stay out of application code, which an OpenTelemetry Collector makes possible: it sits between your services and the vendor as a neutral proxy that handles batching, retries, redaction and fan-out. The span processor should be `BatchSpanProcessor`, not `SimpleSpanProcessor`. Finally, the last batch of spans needs flushing when the process ends, and in Python that is done by calling `provider.shutdown()` on the registered OpenTelemetry provider at exit.